The conversation record is the part of a thinking block's `signature` that the Claude API's preserved-thinking prefix check uses to tell whether earlier content changed. When another model's blocks carry no such record, as observed with Claude Opus 5, giving each model its own system prompt or tool set passes the check. A second case also avoids a break: thinking blocks that the current model cannot read are never prefix-checked at all.